When a customer-owned storage request in Enterprise Frontier Safeguards (EFS, beta) is refused by the Admin API, the full response body is available to read. A Python, TypeScript or C# SDK call from Anthropic fails with an error that carries the body in its text, while the `ant` CLI prints it out in full. Search that body for the error code at `error.details.error_code`.